An operations manager at a logistics company received a tidy review memo on a warehouse software contract and asked whether he could treat it as legal's final answer and sign. The memo had come from the Commercial Counsel plugin in Anthropic's claude-for-legal repository.

He cannot treat it that way yet. The plugin's README states: "Every output is a draft for attorney review — cited, flagged, and gated — not a legal conclusion." It divides the labor in two. The plugin reads the documents, applies the team's playbook (its standing positions on contract terms), finds the issues and drafts the memo. A lawyer then reviews, verifies and decides. The memo in the manager's inbox is the plugin's half of that work, so his next step is to get it to the company's attorney, who checks it and makes the decision.